# A catalog of product descriptions that nobody needs this second

An online store wants Claude to write descriptions for its whole catalog. No shopper is waiting on any single reply, the volume is large, and the team cares about cost. Those conditions also describe summarizing many articles, moderating user posts in bulk, analyzing a big dataset or running a large evaluation suite. Work of this shape belongs on the Message Batches API, which processes Messages requests asynchronously.